**Q: My users paste text containing things like `@src/app` or lines that start with a slash, and the Claude Agent SDK treats them as file references and commands. Can I send the text untouched?**

Use the `verbatimPrompts` option, added in version 0.3.280 of the Claude Agent SDK for TypeScript. With it, prompts are delivered as written: an `@path` is not expanded and slash commands are not dispatched. On current CLIs, no ambient attachments are sent with the prompt either. The option is for Claude Code 2.1.248 and later. Since slash-command dispatch is off for these prompts, a command that a user types on purpose is delivered as plain text too.